`/call-prep` is a skill in Claude's Sales plugin that produces a pre-call brief for an upcoming meeting. The brief covers the attendees, account history, prior call context from transcripts, open opportunity status, and suggested discovery questions. A skill is a saved set of instructions for one task, and this one can be used in any chat after the Sales plugin is added:

```
/call-prep
```